**How do I fix `Schema is too complex for compilation.` from the Claude API?**

*Our structured outputs request to Claude Fable 5.2 started returning `Schema is too complex for compilation.` after we added several optional settings. Where would you start?*

Start by moving parameters into `required` wherever you can. The Claude API compiles your schema into a grammar, and every optional parameter roughly doubles a portion of that grammar's state space. On Claude Mythos Preview and models numbered 5.5 or lower, the same fix applies when a request reaches the limit of 24 optional parameters.

Look for settings that always have a reasonable default. Consider making those required and having Claude write the default explicitly instead of omitting the field.